A person working directly with Claude Fable 5.2 may see a first tool call with no explanation. For roughly 20 percent more output tokens per task, Anthropic's coding tests got an opening message in every run. The change was a system prompt addition that signals intent: state the plan in one line, give brief updates while working, and finish with a short standalone recap of findings, actions and next steps. For more interactive updates, combine it with a reminder that the harness appends after several silent tool-calling steps.